**List Spend Limit Increase Requests: former members are excluded**

The List Spend Limit Increase Requests endpoint (`GET /v1/organizations/spend_limit_increase_requests`), a beta organization endpoint of the Claude API, does not return every request ever made. It leaves out any spend limit increase request whose requester is no longer a member of the organization. The list is therefore not a complete history: a request disappears from the results once the person who made it stops being a member.